Customers of a furniture shop's chat assistant often type a follow-up while the assistant is still working. The developer's code places that text in the next `user` message, beside whatever tool results are ready. The assistant uses async tools on the Claude Messages API for slow delivery quotes, and it reaches other systems through the MCP connector.

Async tools let Claude answer a user's next message while a custom call with `status: "running"` is in progress. A stricter rule applies while a server tool call, an MCP connector call, or a run of Claude's code through programmatic tool calling is unfinished: the `user` message can contain only `tool_result` blocks.

The application should therefore queue the customer's text and check each response. An unfinished `server_tool_use` or `mcp_tool_use` block is one whose `id` no later block in the response has as `tool_use_id`. The queued text goes out once a response leaves none of the three unfinished.